Section 5 (Original Creation) of the Claude for Financial Advisors Contributor License Agreement (CLA), v2.2, contains two representations to Anthropic. The Contributor represents that each Contribution is their original creation. They also represent that their submissions include complete details of any third-party license or other restriction, including but not limited to related patents and trademarks, that they are personally aware of and that is associated with any part of the Contributions. Section 7 handles submissions on behalf of others.